**Timeline of a `/brand-voice:discover-brand` run**

The `/brand-voice:discover-brand` command in Tribe AI's Brand Voice plugin for Claude Cowork instructs Claude to move through a short orientation and then the six steps of the plugin's discover-brand skill.

**Before anything else: orientation.** In 2-3 sentences, and without reciting the full workflow, Claude is to explain what is about to happen. The connected platforms will be searched, a discovery report will be produced, and brand guidelines can optionally be generated and saved to `.claude/brand-voice-guidelines.md` in the working folder. Nothing is saved until the user explicitly approves.

**Step 1: settings.** Claude checks `.claude/brand-voice.local.md`, which holds settings such as the company name, the enabled platforms and the search depth.

**Step 2: platform validation.** Claude examines which platforms are connected. It is to stop if there are no document platforms and to warn if coverage has gaps.

**Step 3: scope.** A brief confirmation with the user settles which platforms to search and whether to include transcripts.

**Step 4: search.** The work is delegated to the discover-brand agent, which carries out an autonomous 4-phase search.

**Step 5: report.** Claude presents the structured discovery report, covering sources, brand elements, conflicts and open questions.

**Step 6: next steps.** The run closes with four offers: generating guidelines, resolving the open questions, saving the report, or expanding the search.